Every assumption in an initiation report has to be written down and given a specific number, across 2,000-3,000 words. That covers revenue growth by category and by geography, margins together with a bridge that shows what drives them, working capital, and capital expenditure (CapEx). The rule is set out under Content Quality in the quality checklist of the initiating-coverage skill, which sits in the equity-research plugin of the anthropics/financial-services GitHub repository.